Back from two weeks of traveling, Luis has hundreds of clips and no idea how to begin shaping them into anything. Cardboard, an AI video editor plugin in the Claude marketplace, offers a starting point for people in his position: more than 50 templates, which it calls recipes. There are recipes for podcast clips, travel montages, launch videos, product showcases and more, so Luis can pick one for a travel montage. A recipe is a beginning rather than a fixed result. After choosing one, he can refine the pacing, the order of the shots and the text until the video feels right to him, working in the chat where each edit plays.